An operations supervisor at a distributor handles purchase requests through a chain of manual handoffs. She would like most of it to run by itself, but she wants a person to look at certain steps. monday, an AI workspace powered by Claude, lets users build an AI workflow from a simple description and decide where people step in. For her, that means describing the request process and choosing the points at which a human takes part. monday's Claude Marketplace listing presents the capability as a way to "Automate any process, end to end," and gives the purpose of the human steps as "so you scale with full control." Both phrases are the listing's own.